"Claude in Microsoft Foundry: control the cost, prove the value" is the title of a webinar that Anthropic listed for November 12, 2026, from 10:00 to 11:00 AM PT. The listing calls it a technical session, and its featured speakers came from both companies: Amanda Wong of Applied AI at Anthropic, along with Aurora Santiago-Moore and Alex Vieira of Microsoft.